A media company runs its Claude models on Google Cloud, and Beatriz, the systems administrator, is rolling out Claude Desktop on 3P to the editorial staff. She has to tell the app which of the company's many cloud projects to use and where the models are located.

For Vertex AI, two managed-configuration keys carry that information. `inferenceVertexProjectId` ("GCP project ID") is the Google Cloud project ID for Vertex AI inference. `inferenceVertexRegion` ("GCP region") is the GCP region where the organization's Vertex AI Claude models are deployed. Both are strings, available since version 1.2581.0.

Beatriz enters the project's ID and the region where her team deployed the models. The project ID is consent-required, so a bootstrap server's value applies by default only after the user approves it. Set through an MDM profile or the local configuration file, it needs no approval.